**Q: I assumed the proxy in a Claude Enterprise MCP tunnel cleans up responses, following redirects and so on. Which proxy setting do I change when its log has `request completed` with a 307?**

None. The proxy hands back the MCP server's response unchanged, so a redirect or a 421 on a `request completed` line came from your server. The correction belongs in the server's settings or in the connector URL, which is the address you entered when adding the connector in claude.ai.

For a 307, or for 301, 302 or 308, edit the connector URL to use the final path, trailing slash included. For a 421, add the host and port of the route's internal URL to the server's allowed hosts.